Speaking a request aloud to Claude instead of typing it does not take the request outside Anthropic's rules. The standard misuse detection and enforcement systems for the model actively watch spoken interactions too. What they enforce is Anthropic's usage policy, which remains fully in effect whenever someone uses voice mode, the two-way spoken conversation feature of the Claude apps.